# How to Run Schema Discovery with data-context-extractor

The data-context-extractor skill in Anthropic's Data Analyst plugin (repository `anthropics/knowledge-work-plugins`) creates new company-specific data skills in Bootstrap Mode. That mode proceeds through Database Connection & Discovery, Core Questions, Generate the Skill, and Package and Deliver. The steps below cover the first phase and the handoff to the second.

**1. Identify the warehouse.** The skill tells Claude to ask, "What data warehouse are you using?" Common answers are BigQuery, Snowflake, PostgreSQL/Redshift and Databricks.

**2. Connect.** Claude uses the warehouse's query and schema tools, which the skill writes as `~~data warehouse`. If the situation is unclear, Claude checks which MCP tools are available in the current session.

**3. List datasets or schemas.** The skill supplies sample exploration queries for two dialects:

```sql
-- BigQuery: List datasets
SELECT schema_name FROM INFORMATION_SCHEMA.SCHEMATA

-- BigQuery: List tables in a dataset
SELECT table_name FROM `project.dataset.INFORMATION_SCHEMA.TABLES`

-- Snowflake: List schemas
SHOW SCHEMAS IN DATABASE my_database

-- Snowflake: List tables
SHOW TABLES IN SCHEMA my_schema
```

**4. Narrow the scope.** Claude asks the user, "Which 3-5 tables do analysts query most often?" and pulls schema details for those key tables.

**5. Move to the core questions.** Once schema discovery is done, the skill calls for five questions, on entity disambiguation, primary identifiers, key metrics, data hygiene and common gotchas. They are to be asked conversationally, not all at once.